**How do I open Claude Code's agent view with a different settings file, and why did I get "Settings file not found"?**

Use `--settings <file-or-json>` with `claude agents`. It overrides settings for agent view, which is in research preview, and for the background sessions you dispatch from it. This example adds one extra directory as well:

```bash
claude agents --settings ./ci-settings.json --add-dir ../shared-lib
```

The value can be a file path or an inline JSON string. A path has to point to a file that exists; otherwise Claude Code exits with the `Settings file not found` error you saw, so check the path. A related flag, `--setting-sources <sources>`, loads only the settings sources you name, again in both agent view and its dispatched sessions.